**Comparing your attempt with a real one**

Liam, a graduate student, has finished auditing a sample support agent. Now he wants to see what someone else's complete run produced, including the code changes, to check his work against it.

The support-desk example in Anthropic's single-agent-loop-kit repository keeps this material in `example-run/`. The directory holds two real runs of the example's runbook, `RUNBOOK.md`. One is a fold, the kit's term for turning a subagent into a skill and tools in the main agent, and it includes the plan, results, traces and diff. The other, found in `as-tool/`, provides the same kinds of material for a subagent that is called as a tool. The directory comes with a condition: read it after the audit. Liam has completed his audit, so he can open both runs now.